Over lunch, Devon thinks of a service that matches neighbors who want to share garden tools. He would like to know whether it works as a real product before his enthusiasm fades, and he has heard that even simple software takes days or weeks of development.

Anthropic's case study on Base44 reported a much shorter path. Base44 turns natural language descriptions into functional applications, and Claude supplies what the case study calls a "first draft" capability. With it, the time from idea to working app fell from multi-day development cycles to same-day deployment. The case study sums up the shift as going from weeks to hours.

For someone like Devon, the method is to describe the app he wants in plain words. The case study says that entrepreneurs on Base44 test ideas the same afternoon they conceive them.